Who should perform the second attempt after a safety classifier declines a Claude API request? If the API should do it within the same request, the choice is server-side fallback, which is in beta. If the app uses the SDK and one client setting is preferred, the choice is client-side fallback, also in beta. If the second attempt follows rules particular to the app, the developer writes it, an approach called your own retry.